Sometimes the material needed for a spreadsheet, deck, document, or email lives in a separate PDF or doc. To have Claude consider it together with the open file, the user drops it into the sidebar of whichever app is in use. Claude can go on to reference that document in the other apps as well. Anthropic provides this feature in Claude for Microsoft 365, which covers Excel, PowerPoint, Word, and Outlook.